Automated safety monitoring is Anthropic's set of automated systems that look for patterns of misuse across many requests. No person sees your content at this step. With Enterprise Frontier Safeguards (EFS), the beta Zero Data Retention offering for eligible organizations, the monitoring analyzes data that is stored in your own cloud account. Any findings are then reviewed by people on your team.